**Emptying Allowed workspace folders or Allowed plugin MCP servers**

**Allowed workspace folders** and **Allowed plugin MCP servers** are lists in the Enterprise Admin Console for Claude Desktop 3P. Removing the last entry from a saved list doesn't turn the restriction off. The list stays set and empty, so it allows none. To lift the limit, select **Not set** in the same row.